**Q: A teammate's pull request says "thinking config complete," and all it does is add the `thinking` field to our Claude API calls. Should I approve it?**

Ask for two more checks first. The `thinking` field is one part of thinking configuration on the Claude API. Display defaults are also part of it, and so are the limits that apply when thinking is used. A change that only sets the field hasn't shown that anyone looked at either.

Have the author confirm the display defaults and the applicable limits in Anthropic's thinking configuration reference. It's also worth confirming the chosen value against the model that the calls target, because what is done with each `thinking` value is defined per model.